`budget_tokens` is the thinking budget in extended thinking, the deprecated Claude Messages API mode for earlier models. Its value acts as a target and does not act as a cap. A supporting model such as Claude Haiku 4.5 can finish reasoning well short of the number given. The sole hard limit in the request is `max_tokens`, so code that needs a firm ceiling should depend on that parameter.